`CMA_HEALTH__CHECK_INTERVAL`, known as `health.check_interval` in the settings file, is a duration: a number with a unit, like `30s` or `5m`. It gives the time between the checks that a self-hosted Claude Managed Agents server makes on its inference credential for the readiness probe. Unset, it is `60s`. The lowest accepted value is `5s`. This file entry checks twice as often as the default:

```yaml
health:
  check_interval: 30s
```